**CORS middleware for browser-based MCP clients**

CORS middleware is what lets a Model Context Protocol (MCP) client running in a browser work with a protected MCP server. It has to do two things: answer preflight requests before authentication runs, and expose the `WWW-Authenticate` header. Adding an origin to the server's list of accepted origins is a separate step, and that step alone doesn't enable CORS.